A research editor finds "$152.30B" on one page of a draft, "25.31" for a valuation multiple on another, and growth figures with no sign. She needs one standard to correct them against. The report template of S&P Global's earnings-preview-beta skill fixes a format for each kind of number:

- Revenue takes 1 decimal place in $B ("$152.3B") and no decimals in $M ("$4,521M").
- Earnings per share takes 2 decimal places ("$1.47"), and so do stock prices ("$172.35").
- Margins take 1 decimal place with a % sign ("24.5%").
- Growth rates take 1 decimal place with a + or - sign ("+5.2%", "-3.1%").
- Market cap takes 1 decimal place in $B ("$562.1B").
- P/E ratios take 1 decimal place with an 'x' suffix ("25.3x").

Under these rules, her revenue figure becomes "$152.3B" and her P/E becomes "25.3x".